**Refactoring plan: splitting an overloaded agent into specialists**

*Starting point.* A team runs one agent on Claude Managed Agents (beta, header `managed-agents-2026-04-01`) that implements features, reviews code, and writes tests under a single long system prompt. The job consists of well-scoped tasks that contribute to one goal, which is the kind of complex work multiagent coordination suits best.

*Step 1: specialize.* The team creates a reviewer agent and a test writer, each with a domain-focused system prompt and tools. Once listed in the `multiagent` block they are predefined agents, which means each runs on its own model, system prompt, tools, MCP servers, and skills.

*Step 2: list them for delegation.* The Python SDK call is:

```python
lead_agent = client.beta.agents.create(
    name="Engineering Lead",
    model="claude-opus-5-6",
    system="You coordinate engineering work. Delegate code review to the reviewer agent and test writing to the test agent.",
    tools=[
        {"type": "agent_toolset_20260401"},
    ],
    multiagent={
        "type": "multiagent_20261001",
        "subagents": {
            "type": "enabled",
            "predefined_agents": [
                {"type": "agent", "id": reviewer_agent.id},
                {"type": "agent", "id": test_writer_agent.id},
            ],
        },
    },
)
```

*Step 3: account for the defaults.* With this type, inline agents (unsaved helpers defined during delegation) and dynamic workflows (background programs that run many agents) remain enabled until someone turns them off. The lead is therefore not limited to the two specialists. For a workflow to use the reviewer, it has to appear in `workflows.predefined_agents`.

*Step 4: parallelize and escalate.* Independent subtasks, such as analyzing separate files, can fan out simultaneously for the lead to synthesize. For the hardest subtasks, the team adds `"advisor": {"type": "enabled", "model": "<model id>"}` directly to the `multiagent` block, not to `predefined_agents`. The session's primary thread, its session-level event stream, can then consult that model mid-turn.

*Platform check.* Amazon Bedrock supports neither the `multiagent_20261001` type nor advisor models.